**How big does a self-hosted Claude Code runner need to be? It's just a daemon, right?**

The runner process is the wrong thing to size for. In a Claude Code self-hosted environment (public beta on Team and Enterprise plans), a runner executes cloud sessions inside your network, and its own job is limited: it polls for work, prepares each session's checkout, runs your lifecycle hooks, and starts and supervises the session processes.

The real load belongs to the sessions. Each one is a Claude Code process together with everything that process launches, such as builds, test suites, package installs and MCP servers. Choose the CPU and memory of the container or host according to what those sessions consume.